**Q: How often does Claude Code's auto mode block something in practice? Is there a number from a real company?**

Gusto has one. Martin Emde's team, AI Dev Tools, ran its own analysis and found that roughly 10% of Claude Code session transcripts since mid-May 2026 included an auto mode denial. A denial is a case where the auto mode classifier, which evaluates each action an agent wants to take, blocked one. The figure counts session transcripts that contained a denial, not individual commands, and it describes that team's analysis at Gusto. Anthropic's August 7, 2026 article presents it as evidence that the classifier is doing real work without dragging on legitimate tasks.